**Q: Has Anthropic shared a real case of someone going from a vague idea to something usable with Claude Fable 5?**

It described one from its own staff in a July 16, 2026 article. A data scientist at Anthropic brought an idea for a new analytics dashboard to Claude Cowork while the team was still figuring out what it should show. According to Anthropic, Claude Fable 5 could read the team's usage data during the conversation, so it knew which problems take weeks to get noticed, and it ranked the metrics that would have caught them sooner. By the end of the conversation, the data scientist had a shortlist of metrics worth adding and a clickable prototype.